The secure sign-in form is a form in which Claude may ask a user to enter sign-in details while it browses. It appears in both of Claude's browsers: the built-in browser of Claude Desktop and the Claude in Chrome extension. Claude may request it during scheduled tasks and on single sign-on pages too. Its design goal is to keep passwords out of the conversation with Claude, though it doesn't eliminate every risk. Some organizations don't have the form.